**New to administering Claude Console here. I removed a contractor from our organization yesterday, but a workspace API key he used still seems to be live. Did the removal fail?**

A live key doesn't show that the removal failed. Workspace API keys continue to work when a user is removed from the organization, so taking the contractor out does not by itself disable that key. Personal keys behave differently and stop when their user is removed. So do keys in the Claude Code workspace, which are tied to their creator.

Handle the workspace key as its own offboarding step. The Admin API can change the status of an existing key, and any replacement gets created in the Claude Console. Verify that both the removal and the key change succeeded, since a failed request leaves access in place.